To get grouped data out of Claude, the author of a school-bus notification service makes three separate calls, one for the message, one for the error details, and one for the tracking ID, and then stitches the pieces together. He assumed that each call could return only a flat object.

One call is enough. With structured outputs, where Claude's response follows a JSON schema sent with the request, the Pydantic model passed as `output_format` to `client.messages.parse` in the Anthropic Python SDK can contain other `BaseModel` classes:

```python
from pydantic import BaseModel

client = Anthropic()


class Payload(BaseModel):
    message: str


class APIError(BaseModel):
    code: str
    detail: str


class Metadata(BaseModel):
    request_id: str


class APIResponse(BaseModel):
    status: str
    data: Payload
    errors: list[APIError] | None = None
    metadata: Metadata


response = client.messages.parse(
    model="claude-opus-5-6",
    max_tokens=1024,
    output_format=APIResponse,
    messages=[
        {
            "role": "user",
            "content": "Write an API response: request req_2abc3def names an unknown bus route.",
        }
    ],
)
```

Only the top-level `APIResponse` is passed. `Payload`, `APIError`, and `Metadata` come along as its field types.